**Q: Half of our contracts are scans and a few are Word files. Will Contract Reasoning read those out of the box?**

Not until you install liteparse (`@llamaindex/liteparse`). The Contract Reasoning skill in the Claude for Healthcare plugin requires it for scanned PDFs and for any DOCX, XLSX or PPTX file:

```bash
cd <plugin>/servers/documents && npm install
```

Liteparse is the skill's only extractor that can perform OCR, the recognition of text in scanned pages. When measured on a scanned page, `pdftotext -layout` returned 0 characters. Without liteparse, a scanned contract is therefore filed as unreadable and drops out of every answer. A corpus made up of text-layer PDFs works without it.